**Adaptive thinking plus `effort` as the replacement for a thinking budget**

`thinking={"type": "adaptive"}` combined with `output_config={"effort": ...}` controls thinking on Claude Opus 5.6. The pair replaces a budget such as `thinking={"type": "enabled", "budget_tokens": 10000}` from a model like Claude Opus 4.6. Begin with `medium` and try several levels on your own tasks, instead of converting the old `budget_tokens` number into a level. In the Python SDK:

```python
client.messages.create(
    model="claude-opus-5-6",
    max_tokens=16000,
    thinking={"type": "adaptive"},
    output_config={"effort": "medium"},  # or "max", "xhigh", "high", "low"
    messages=[{"role": "user", "content": "..."}],
)
```